A solo developer is finishing her first mobile puzzle game in Unity. She already uses Claude Code for everyday programming, and she now has three jobs ahead of her: completing the gameplay, finding a way for the game to earn money, and making it run faster. She wonders whether the engine's own maker offers anything for Claude Code that she could use.

It does. The Unity plugin is Unity's official plugin for Claude Code, and it is listed on the Claude marketplace at claude.com/marketplace/plugins/unity. The plugin ships curated skills in three broad areas: game development, monetization, and performance optimization. Those areas line up with her three jobs of building the game, earning revenue from it, and improving how it performs. To find the plugin, she opens that marketplace address, where the listing appears under the name Unity.